"Confirm Required Credentials" is step 2 of the Video SDK React Native runbook in the partner-built Zoom plugin for Claude (anthropics/knowledge-work-plugins). It lists three things that a Zoom Video SDK React Native app needs. The Video SDK app credentials, meaning the SDK Key and Secret, are stored server-side. The session token, a JWT (JSON Web Token), is generated by the backend. The session fields `sessionName`, `userName` and role type are resolved before the app joins.